**Q: My agent loop on `claude-opus-5-6` can only process one tool call per step. Where does the "one at a time" setting go?**

It goes inside `tool_choice`. Parallel tool use is on by default in the Claude Messages API, so Claude Opus 5.6 might call several tools in one response, which then holds several `tool_use` blocks. Set `disable_parallel_tool_use: true` to turn that off:

```json
{
  "tool_choice": { "type": "auto", "disable_parallel_tool_use": true }
}
```

With the `auto` type, each response then contains at most one tool call. "At most" includes zero, because `auto` leaves the decision to the model, so your loop should also handle a response with no `tool_use` block. Stay with `auto` here, since Claude Opus 5.6 returns a 400 error for the forcing types `any` and `tool`.